Among the Anthropic-provided tools is the memory tool, which gives Claude 4 and later models files that persist between sessions. Its status is stable on each platform listed for it:

- Claude API
- Amazon Bedrock
- Amazon Bedrock (bedrock-runtime)
- Claude Platform on AWS
- Claude Models on Google Cloud (Anthropic managed)
- Claude Models on Google Cloud (Google managed)
- Microsoft Foundry